# Preflight checklist: the first Connectors API call from a compliance tool

Run through these checks before a tool built on a Compliance Access Key reads a Claude Enterprise organization's connectors.

1. **Look for the endpoints in the Admin API.** Connectors and members' connector requests are served by the Admin API's Connectors API, and plugins and plugin marketplaces by its Plugins API. Neither is part of the Compliance API.
2. **Confirm that the Compliance API is on.** A Compliance Access Key can call the read endpoints of those two APIs only while it is.
3. **Check the scope.** The key needs `read:compliance_org_data`.
4. **Check eligibility.** The Connectors API is in beta for Claude Enterprise organizations. An organization with HIPAA readiness enabled can't use it.
5. **Add the beta header to every request.** Without `anthropic-beta: ce-connectors-2026-09-16`, the endpoints answer 404 Not Found.
6. **Decide which organization to read.** A call covers one organization, chosen with the `organization_id` query parameter, which takes a linked organization's UUID or its `org_`-prefixed ID. Omit it and a key covering the parent organization reads the linked organization where the key was created. A key with no organization of its own has to send the parameter every time. A key restricted to one organization reads that organization and no other.

A first request that passes all six checks:

```bash
curl --fail-with-body -sS \
  "https://api.anthropic.com/v1/organizations/connectors?organization_id=91012d09-e48b-438e-a489-1bebfd8fa6f9" \
  -H "x-api-key: $ANTHROPIC_COMPLIANCE_ACCESS_KEY" \
  -H "anthropic-version: 2026-10-21" \
  -H "anthropic-beta: ce-connectors-2026-09-16"
```

Expect the organization's connectors in return, including any that Anthropic added. For each one, the response shows whether it's on, which tools it restricts and who added it. To fetch a single connector afterward, request `GET /v1/organizations/connectors/{connector_id}` with that connector's `id`.